An engineer building an assistant for creative software has to choose among several models and has no obvious right answer to grade against. Descript faced this when picking a model for Underlord, its video editing agent. It evaluated frontier models with an internal framework of three dimensions: "Don't break things," "Do what I asked," and "Do it well." The team ran more than 100 test cases drawn from real user queries and weighted them toward nuanced and difficult edits. Each test is scored by an LLM-as-judge, a language model acting as the grader, which the team has calibrated against human reviewers. The framework fit the job because Underlord's underlying model needed to reason about creative intent, coordinate dozens of tools, and make judgment calls about narrative flow.